**Q: I've always told my summarizer to cover the whole transcript evenly and to repeat the system instructions so nothing gets lost. Is that the right approach with Claude?**

The Claude Cookbook recipe "Session memory compaction" does both differently. The `<compression-rules>` block of its session memory prompt weights recent messages more heavily, because the end of the transcript is the active context. It also leaves out system context that will be re-injected separately, along with pleasantries, acknowledgments and filler. These are the relevant lines:

```
- Weight recent messages more heavily—the end of the transcript is the active context
- Omit pleasantries, acknowledgments, and filler ("Sure!", "Great question")
- Omit system context that will be re-injected separately
```

In the recipe's Python chat class, the system message is passed through the `system` parameter on each request.